# Worked Example: Matching "the Harrington IRA" in the alts-brief Skill

An advisor using Anthropic's Claude for Financial Advisors plugin asks for an alternative-investments brief on "the Harrington IRA". The plugin's alts-brief skill sets out how Claude should establish whose holdings these are.

**Fixing the entity.** The request names an IRA, so the IRA is the subject. Because alternatives are often held beneath the household (in an IRA, a trust, one person's name or a single account), the skill has Claude keep the advisor's "identity grain" as stated. Expanding the request to the whole Harrington household without saying so would break the rule, as would shrinking a household request to one account.

**Checking the name.** A name match alone is never enough to proceed. The skill reads no CRM, so the check takes place inside the reads, which are platform queries dispatched to subagents with the name and grain as the advisor gave them. Claude is told not to call a platform's tools itself for a quick look first, since that call would be a read, and reads are dispatched.

**Outcome A: an ambiguous match.** A read finds several candidates, or a different household. It returns this status along with what it saw:

```
IDENTITY MISMATCH
```

Claude then shows the candidates and asks the advisor which one is meant before building anything on it.

**Outcome B: no match.** Nothing is connected, or nothing is found, so no read matched "the Harrington IRA". In that case the brief states that the name and grain are as the advisor gave them.